Token counting returns an estimate of a message's input tokens before the message goes to Claude, and the platform decides which models it supports. For the Messages API, six platforms cover all models: the Claude API, Amazon Bedrock, Claude Platform on AWS, Claude Models on Google Cloud (Anthropic managed), Claude Models on Google Cloud (Google managed) and Microsoft Foundry. Amazon Bedrock (bedrock-runtime) is narrower. It covers four models, namely Claude Opus 4.6, Claude Opus 4.5, Claude Sonnet 4.6 and Claude Haiku 4.5, through Amazon Bedrock's `CountTokens` API.